Before resending a conversation, a data-pipeline debugging assistant rewrites parts of it. It shortens old log dumps and rewords a few earlier turns. The code was written on the assumption that past messages in a Claude API request can be changed freely.

That assumption needs review for two reasons. An edit to anything already sent can restart the prompt cache, which removes the faster start that comes from skipping reprocessing. Separately, the Claude API checks certain edits to conversation history under preserved thinking, so code that edits history may need migrating to preserved thinking.

The developer lists every place where the assistant alters earlier content and compares the list with the Preserved Thinking documentation, which says which edits the API checks. Where the aim is only a shorter history, context editing or server-side compaction restarts the cache only when it clears or summarizes.